**True or false: tool results in the SDK tool runner**

Each statement concerns the tool runner, the beta helper in Anthropic's SDKs that executes Claude's tool calls and returns each outcome in a `tool_result` block.

**"A Go loop can catch a handler's error on its way to Claude."** False. The Go runner converts a returned error into a tool result with `is_error: true` internally, and interception is not currently supported. A handler that wants different error content deals with the error itself and returns a result in place of the error.

**"Go tools cannot use prompt caching on their output at all."** False. The Go runner has no hook for the outer `tool_result` block, but the handler can set `cache_control` on the inner content blocks it returns, for example through `CacheControl: anthropic.NewBetaCacheControlEphemeralParam()` on a `BetaTextBlockParam`.

**"A C# application cannot add `cache_control` to a result before the runner appends it."** True at present. The C# runner assembles the block on its own and offers nothing for changing it.

**"That means a C# tool has no say over what Claude reads after a failure."** False. Throwing `BetaToolError` inside the tool body sets the error content, and the runner sends it with `is_error: true`.

**"In Python, the edited response is appended alone."** False. After changing the value from `runner.generate_tool_call_response()`, the code calls `runner.append_messages(message, tool_response)` with the assistant message first and the edited response second. Making that call is how the original result is kept from being appended automatically.

**"Tool errors stop the runner by default."** False. The default is to pass them back to Claude, which can then respond to them.